# Timeline of one message thread, from first request to deletion

A document assistant built on the Claude Messages API uses Message Threads (beta, header `message-threads-2026-08-12`) while a user asks about a report file.

**10:00.** The app sends a create request with `system`, `tools`, the report and the first question. The API stores the conversation and the reply under the response `id`. That stored copy sits in memory, encrypted under a server-managed key, and is never put in durable storage. The feature is nonetheless not ZDR eligible.

**10:03.** A cleanup job proposes removing the report, since it was already sent. The app keeps it. A thread refers to files by reference, so each file the conversation uses has to remain available.

**10:04.** A continue request succeeds. Its stored response restarts the 5-minute expiry.

**10:20.** The user returns after a break. The thread expired 5 minutes after its last request, and the continue request gets a 404 `thread_not_found`. The app replays: it sends the full conversation from its own copy in a new create request.

**10:50.** The conversation on the second thread has become long. Threads are append-only and do not support compaction, so the app writes a summary itself and sends it as an ordinary message in a third create request, again with `system` and `tools`.

**By 11:04.** The first thread, last used at 10:04, is gone. The API deletes a thread no more than 1 hour after its last use, and there is no API for listing, reading or deleting one yourself.